Record replacement in the beta Claude Tag API (Claude Enterprise organizations only) changes a Slack channel's `slch_` ID when someone sets it up again in claude.ai with read-only mode off. It's possible only if both conditions hold. The channel was set up with no settings, for example by Claude's first use, by adding Claude in Slack, or by a request with no settings. And nobody has stored a setting or attached a Claude Tag Bundle since. A code channel's starting model isn't counted as stored, nor is a reply mode a person chose in Slack, even if reads return it.